Halfway through a long refactor, Kwame wanted to reread a conversation from last week about his database schema. He uses Claude Code in VS Code, in an editor tab, and he had once stopped a running job by closing a tab after looking up an old chat. Since then he had waited for Claude to finish before looking anything up.

He can drop that habit. In Claude Code 2.1.354 (December 21, 2026), the VS Code extension changed how Session history, the list of earlier sessions, behaves in an editor tab. While Claude is working, the picked session opens in a new tab, so closing that tab no longer stops the work.

Kwame opens Session history, picks the schema conversation, reads it in its new tab and closes it. The refactor continues in the original tab.